Where a TXT value should be, the operations lead of a regional news-digest network finds only a sentence of explanation. The network gives each city edition its own address, and she is publishing the newest one as a Linked billing app, the beta Claude Platform OAuth feature that bills API usage to customers who link their organizations.

The **Prove your domain** dialog box in the Claude Console sometimes displays a message in place of a DNS record. One example says that the organization already has 20 domain names. Whatever the message reports, she can't continue until it's resolved, and with no record to add, waiting on DNS won't help. Her next step is to read what the message names and contact Anthropic support for help at https://support.claude.com/en/articles/9015913-how-to-get-support.